# Code review: a Claude for M365 bootstrap `skills` response

The endpoint under review supplies admin-provisioned skills to the Claude Office add-ins on a third-party platform deployment.

```json
{
  "skills": [
    { "name": "brand-deck", "description": "Formats decks.",
      "url": "http://files.example.com/deck-v1.zip" },
    { "name": "budget-model", "description": "<several paragraphs>",
      "content": "<large base64 payload>" },
    { "name": "brand-deck", "description": "Formats decks.",
      "url": "https://files.example.com/deck-v2.zip" }
  ]
}
```

**Duplicate `brand-deck`.** The add-in keeps a single skill per name, using the last entry in the first entry's slot. Users get v2 in position one and v1 is discarded. Delete the first entry.

**The `http://` address.** It would fail if it were ever used, since a skill `url` must be HTTPS, and redirecting to HTTPS won't help because redirects aren't allowed. Confirm that the host sends CORS headers for `https://pivot.claude.ai` and delivers each file within 15 seconds. Time spent waiting for a connection counts. The add-in fetches as many as 20 files at once, while HTTP/1.1 gives a browser about six connections to a host, so enable HTTP/2 as this list grows.

**Large inline `content`.** This payload travels inside the bootstrap response and counts toward its 10-second limit. Move it to a `url`, which is downloaded after the call and only if the skill is kept. Trim the file too, because every loaded skill is held in memory.

**Long `description`.** The name and description of each kept skill go to the model with every request, adding size and cost. Shorten it.

**No `sha256`.** As written, the v2 file downloads on every load of the array, including each time someone opens a list of skills. Add the file's SHA-256 as 64 hexadecimal characters; a pane with a copy then downloads again only when the hash changes, and a mismatching file is refused.